Every night at two, a university registrar's office wants a job to create the next day's online advising sessions in Zoom. Nobody will be awake to click an approval button. For this kind of work, the Zoom plugin's authentication-flows guide, in Anthropic's knowledge-work-plugins repository, recommends Server-to-Server OAuth and labels it "Recommended for Backend". The reason is that the flow requires no user interaction. The other supported flows need a person: Authorization Code and Authorization Code + PKCE use a user consent flow, and Device Code has the user enter a code on a separate device. The guide describes Server-to-Server OAuth as best for automation, scheduled tasks and backend services. The registrar's job authenticates with the app's Account ID, Client ID and Client Secret and receives an access token that lasts 1 hour.